Once a case status summary is drafted, the choice of what happens next stays with the lawyer, who selects from a list of options fitted to the summary just written. That list is the next-steps decision tree, specified under `## Outputs` in the CLAUDE.md config file of Anthropic's legal-clinic plugin. Ending with it is an instruction given to Claude by the plugin's `status` skill in the claude-for-legal GitHub repository, which treats the tree itself as the output.